A scheduled task in Claude Desktop on third-party (3P) 20.10192.0 or later keeps running when its model leaves the configured model list. It continues on a same-family model of the same or a newer version, or else on the default model. The switch isn't permanent. If the administrator lists the task's original model again, the scheduled task returns to that model.